Three common needs on Claude Platform each map to an Anthropic-hosted tool. An application that has to find information on the internet and get citations with it uses web search. One that has a URL and wants the full content behind it uses web fetch. One that needs Python written and run in a sandbox, for example to compute a standard deviation, uses code execution. These are the main server tools, meaning Anthropic executes them and the developer only declares them in the request.